An online auction house uses Claude Haiku 4.5 to write lot descriptions, and volume spikes in the days before each big sale. The engineer planning the switch to Claude Haiku 5.5 hears from operations that the company signed a capacity commitment with Anthropic last year, and assumes it will simply follow the traffic to the new model.

That commitment is Priority Tier, and it will not carry over, because Priority Tier is not supported on Claude Haiku 5.5. An organization with a Priority Tier commitment on Claude Haiku 4.5 has to plan capacity for Claude Haiku 5.5 separately. For the auction house, capacity becomes its own line in the migration plan, settled before requests change from `claude-haiku-4-5` to `claude-haiku-5-5` and handled apart from the code changes to the Messages API calls.